Jonas builds a web tool for freelance interpreters, who use it to join Zoom meetings hosted by their clients' companies. His tests have all used meetings on his own account, and before launch he asks whether joining someone else's meeting demands anything extra.

It does. The zoom-meeting-sdk-web skill in the partner-built Zoom plugin (anthropics/knowledge-work-plugins) flags a March 2026 authorization change for the Zoom Meeting SDK for Web: apps joining external meetings need OBF or ZAK tokens, the two token types that the skill names for this purpose. Its list of common failure points includes missing OBF/ZAK requirements for meetings outside the app account, which is exactly the kind of meeting that the interpreters join.

Jonas therefore has to plan for an OBF or ZAK token in addition to the Meeting SDK signature fetched from his backend. The skill's index points to `SKILL.md#authorization-requirements-2026-update` for OBF tokens.